Priya runs operations for a small climbing gym and wants a booking app that takes payments and stores member records, but she has never written code. A friend points her to Bolt, a vibe coding tool built by StackBlitz. Vibe coding here means describing an application in natural language and having the tool build it. Bolt lets users build full applications this way, and it includes built-in integrations for databases, payments and deployment, which are the three pieces Priya's app needs: somewhere to keep bookings, a way to charge members and a way to put the app online. Bolt is powered by the Claude Agent SDK, Anthropic's collection of tools that helps developers build agents on top of Claude Code.